**`supports_1m` and `max_input_tokens`**

`supports_1m: true` is an optional setting on a model object in an LLM gateway's `/v1/models` response. Claude Desktop on third-party (3P) reads it as marking the discovered model as supporting the 1M-token context window. A `max_input_tokens` value of 1,000,000 or more on the model object has the same effect. Either one does for a discovered model what `supports1m` does on an `inferenceModels` entry, and neither applies when the app skips the `/v1/models` call.